**What happens when I ask to have the Tactician take a look?**

With the What If the Tactician Built This plugin, that request calls for a review. According to the plugin's listing in the Claude marketplace, it gives a "plain-verdict review" when the user asks to have the Tactician take a look. The listing says the review identifies "the one narrow path that still wins with its deliberate sacrifice named." In other words, the review singles out one winning route, and it states what is given up on purpose in order to take that route. These are the listing's claims about the plugin, which is made by Lex from SigmaStudioz and intended for negotiation strategy.